To ask Claude about a PDF or text file already stored with the Files API, a TypeScript request needs two pieces of user content: the question as a text block and the file's ID (`uploaded.id` from the upload) in a document block. The reply is an array of blocks, so the code prints `block.text` only where `block.type === "text"`. Both pieces are sent with `client.messages.create`.

```typescript
const response = await client.messages.create({
  model: "claude-opus-5-6",
  max_tokens: 16000,
  messages: [{
    role: "user",
    content: [
      { type: "text", text: "What are the main results in this report?" },
      {
        type: "document",
        source: { type: "file", file_id: uploaded.id },
        title: "Q4 Report",
        citations: { enabled: true },
      },
    ],
  }],
});

for (const block of response.content) {
  if (block.type === "text") console.log(block.text);
}
```